# Dependency audit: SDK versions for user profiles on Claude Models on Google Cloud (Anthropic managed)

Most features on Claude Models on Google Cloud (Anthropic managed), the platform that Anthropic operates, have the same availability as on the first-party Claude API. User profiles are one of the few exceptions, alongside items such as fast mode, MCP tunnels, computer use tool versions and self-hosted sandboxes. Here both the operation and the client version matter.

**Operations.** Create, retrieve, list and update work on this platform. Delete is not listed for it in the documentation.

**Client versions.** Compare each installed SDK with this table.

| SDK | Affected versions | What goes wrong |
|---|---|---|
| Python | before 2.3.0 | Calls go to the workspace URL |
| TypeScript `@anthropic-ai/google-cloud-sdk` | before 1.1.1 | Calls go to the workspace URL |
| Java | before 3.3.0 | Calls go to the workspace URL |
| C# `Anthropic.GoogleCloud` | before 1.0.1 | Calls go to the workspace URL |
| PHP | before 1.3.0 | Calls go to the workspace URL |
| Go | before 2.3.0 | Only `client.Beta.UserProfiles` exists |
| Ruby | before 2.3.0 | Raises `NotImplementedError` |

**Remedy.** Install the latest SDK client. The alternative is to call the organization-level base URL.

**Sample audit.** A company has a Java service on 3.2.0, a TypeScript service on `@anthropic-ai/google-cloud-sdk` 1.1.1 and a Ruby job on 2.2.0. The Java service is below 3.3.0, so its user profile calls reach the workspace URL and fail. The TypeScript service is past the affected range. The Ruby job raises `NotImplementedError` and needs an upgrade.